**Does adding a request hook to the self-hosted Agent Proxy change our disk requirements?**

Yes. With a request hook, the executable that can block or answer requests, the self-hosted Agent Proxy passes request bodies and the hook's output through files in its temporary folder. That folder is `TMPDIR`, and the default is `/tmp`.

Put the folder on a disk you trust, since request bodies are written there. For size, allow room for `SELF_HOSTED_AGENT_PROXY_HOOK_MAX_PROCESSES` bodies, each at the hook's body limit, which `SELF_HOSTED_AGENT_PROXY_HOOK_MAX_BODY_BYTES` sets. Add space on top of that for the hook's output.